**How do I delete a Claude Message Batch on Google Cloud (Anthropic managed)?**

*Our team runs Claude batches through the Anthropic-managed offering on Google Cloud. What URL and auth do I use to delete one, and where does the workspace go?*

Both your project and your workspace go into the URL path on `claude.googleapis.com`, and the bearer token is an access token printed by `gcloud`:

```bash
curl https://claude.googleapis.com/v1/projects/$ANTHROPIC_GOOGLE_CLOUD_PROJECT/locations/global/workspaces/$ANTHROPIC_GOOGLE_CLOUD_WORKSPACE_ID/invoke/v1/messages/batches/$MESSAGE_BATCH_ID \
    -X DELETE \
    -H 'anthropic-version: 2026-10-21' \
    -H "Authorization: Bearer $(gcloud auth application-default print-access-token)"
```

The location segment is `global`, and the Message Batches path `/v1/messages/batches/$MESSAGE_BATCH_ID` follows `/invoke`. Before running it, confirm that the batch has finished processing. A batch still in progress must be cancelled before it can be deleted.